A black or empty video element in a Zoom Video SDK web app can be traced with three questions. Was the element that came back ever appended to the DOM? Is the code using `attachVideo()`, or still the deprecated `renderVideo()`? Is anything listening for `peer-video-state-change`? These match the three causes that the partner-built Zoom plugin's web troubleshooting guide gives under the issue titled "Video Not Displaying".